A game studio's build agent has collected secrets over months, and nobody remembers which of them let sandbox scripts reach Claude. The developer needs to know what to look for.

For Claude Managed Agents (beta), where the Claude API rejects some calls from `limited` cloud sandboxes, migration begins with a search of the files, repositories, agent prompts and deployments that sessions use.

| Credential | Search strings |
| --- | --- |
| API keys and Claude Code routine tokens | `ANTHROPIC_API_KEY`, `sk-ant-`, `claude_code/routines` |
| Claude API access tokens | `ANTHROPIC_AUTH_TOKEN`, `ANTHROPIC_PROFILE`, `fdrl_` |
| Self-hosted worker credentials | `ANTHROPIC_ENVIRONMENT_KEY`, `ANTHROPIC_WORK_SECRET` |

The developer also checks vault credentials, the credentials stored in Managed Agents vaults, for API keys from any Claude organization. With the inventory in hand, the next job is to locate the code that calls the Claude API from the sandbox with each key.